The effort parameter is tuned in two stages: begin at the recommended effort level for the chosen Claude model, then adjust it according to eval results. Several Claude models support the parameter, which trades intelligence for speed and cost, and `xhigh` and `max` are among its levels. Tuning it often works better than switching to a different model.